# Code review: a TypeScript polling loop for MCP tasks over Streamable HTTP

The snippet below handles tasks from the MCP Tasks Extension (SEP-2663, created 2026-04-27, status Final; the current MCP specification takes precedence for later changes). `send(method, params, headers)`, `finish` and `askUser` are the author's own helpers.

```typescript
const task = await send("tasks/get", { taskId }, { "Mcp-Method": "tasks/get" });

if (task.resultType === "complete") {
  return finish(task);
}
if (task.status === "input_required") {
  await askUser(task.inputRequests);
  return send("tools/call", originalParams, { "Mcp-Method": "tools/call" });
}
```

**Comment 1: a required header is missing.** `Mcp-Method` correctly holds the JSON-RPC method name. Over Streamable HTTP, though, `tasks/get`, `tasks/update` and `tasks/cancel` MUST also carry `Mcp-Name`, the SEP-2243 header, set to `params.taskId`. Add `"Mcp-Name": taskId`.

**Comment 2: the loop exits on the first poll.** In the SEP's example flow, `resultType` is `"task"` only on the initial `CreateTaskResult`, the reply that announces the task. Each `tasks/get` reply has `"complete"` there, even for a task that is `"working"` or `"input_required"`. This branch would always fire, leaving the input branch unreachable. Test `task.status === "completed"` to detect successful completion.

**Comment 3: wrong way to deliver input.** Resending `tools/call` treats `inputRequests` as if they were SEP-2322 multi round-trip requests. The shapes are similar, yet the mechanism differs: task input requests show up through `tasks/get` and are answered through `tasks/update`, with no retry of the original method.

**Comment 4: keep polling after the update.** Once the call is changed to `tasks/update`, do not expect the tool's output in its reply. The example acknowledgement contains nothing but `{"resultType": "complete"}`. The server handles the input asynchronously and returns the task to `working`, and the client observes that on a later `tasks/get`.